The AccuWeather® plugin for Claude, a hyper-local forecast and alert plugin in the Claude marketplace, has nine tools. Its listing gives their names as follows:

```
widgets-current-claude
widgets-daily-claude
widgets-gov-alert-map-claude
widgets-historical-claude
widgets-hourly-claude
widgets-map-claude
widgets-minutecast-claude
widgets-search-claude
widgets-todayTonightForecast-claude
```

Every name begins with `widgets-` and ends with `-claude`, and `widgets-todayTonightForecast-claude` is the only one that contains capital letters.